**One of my hillclimb variants looks fishy, so I filled in `suspicious.note`, expecting it to drop out of the charts. It's still there. Bug?**

That behavior is intended. In the hillclimb eval report, `report.html`, a variant's `suspicious.note` is an annotation for the reader. It surfaces as a WARNING badge, and hovering over the badge shows the text of the note. The field does not exclude the variant from tables or charts, so a flagged variant keeps appearing beside the baseline and the other variants. Write the note so that someone comparing variants learns what the concern is when they hover. This rule is part of how the renderer treats state written in the hillclimb state schema (v2).